**The API key and Anthropic profile warning in Claude Code**

Claude Code shows a warning when an API key and an Anthropic profile are both set. Version 2.1.327, released on November 17, 2026, improved that warning with two pieces of information. It began stating which of the two is in use, and it began explaining how to switch to the profile.